**Q: My tear sheet shows three years of financials, so why would the S&P Global skill fetch a fourth?**

The extra year exists for a calculation. The tear-sheet skill in the S&P Global plugin (anthropics/financial-services) tells Claude to always pull 4 fiscal years of financial data even though only 3 years are displayed. Year-over-year (YoY) revenue growth compares a year with the one before it, so the first displayed year needs the fourth, earliest year as its base.

Without that earliest year, the growth rate for the first displayed year would show "N/A". The skill notes that such a gap "looks like missing data, not a design choice."